**Prompt caching in a direct off/on comparison**

Prompt caching lets Claude API requests read repeated context from a cache instead of paying the input price for it again. Anthropic tested its effect directly on August 19, 2026 by running a 20-issue triage job on Claude Sonnet 5 both without and with it, three runs each. The requests set `max_tokens` to 700 and specified no thinking option. Sessions averaged $3.36 USD with caching off and $0.57 USD with caching on, which is a saving of 83%.